A process engineer at a water treatment works knows her plant well but has never laid out a formal model of its kinds of equipment and how they relate. She also wants to see the plan before anything is created. In the Timebase Atlas plugin on the Claude marketplace, the build-domain component designs and builds a Timebase Atlas domain ontology end to end, the ontology being the domain's entity types, properties, data types and relationships. The steps come in order. It interviews the user, then plans those entity types, properties, data types and relationships. Next it gets approval, and after that it writes them with the Atlas MCP tools. The approval step gives her a look at the plan before the writing begins.